**`--auth-token` and `--api-key`: why `ant` v2.0.0 rejects them**

`--auth-token` and `--api-key` no longer exist in v2.0.0 of `ant`, the Claude API command-line tool. A command that includes either one stops with `flag provided but not defined`. Both had printed a deprecation warning since v1.27.0. The reason for the removal is exposure: a secret given as a flag value shows up in process listings and shell history.

```bash
# Stops with an error in v2.0.0
ant --api-key "$KEY" models list
```